**Headers of Archive Agent**

Archive Agent (`POST /v1/agents/{agent_id}/archive`), the beta Claude API endpoint for archiving a Managed Agents agent, lists three headers, and each is marked optional:

- `anthropic-version`: a string
- `anthropic-beta`: an array of `AnthropicBeta` values
- `anthropic-workspace-id`: a string

Of the three, only `anthropic-beta` is typed as an array; the other two each hold one string.